Before a GitLab job can reach Claude models through AWS, the AWS account must have Amazon Bedrock access to those models, and AWS IAM must list GitLab as an OIDC identity provider. An IAM role is also needed: it carries Amazon Bedrock permissions, and its trust policy limits use to the specific GitLab project and refs. Together these are the AWS prerequisites for running Claude Code GitLab CI/CD, currently a beta integration, on Amazon Bedrock.